A brand protection manager at a footwear company has an escalation chart and a style guide sitting in a shared folder, and she dreads typing them out again while setting up a new legal tool. The ip-legal plugin in Anthropic's claude-for-legal repository addresses this in its cold-start-interview skill, the setup conversation that writes a practice profile. The skill tells Claude to assume that a company description, playbook, escalation matrix, style guide, handbook, jurisdiction list or matter portfolio probably already exists in writing, and to request a link or paste before asking anyone to type from memory. For anything longer than a sentence, the default ask is "Paste a link or a doc, or give me the short version". The skill's stated reasoning is that an interviewer who makes people re-type what they have already written has failed the first job of an interviewer.